The right starting point for learning Claude Tag depends on a person's role. Someone who has to set it up for other people in the organization begins with the admin setup guide. A knowledge worker who recently got access in their channels, and wants to learn to delegate work to Claude, check what comes back and improve its usefulness to the team over time, is the audience for the Claude Academy course "Introduction to Claude Tag".